**Which part needs to fit a schema: the answer or the tool arguments?**

That question picks between two separate Claude API features. If the arguments that Claude passes to your function must agree with the tool's `input_schema`, add `"strict": true` to the tool's definition. This is strict tool use, and it applies to each completed call. If Claude's reply itself must be JSON of a given form, place a JSON schema in `output_config.format`, which is structured outputs. For the second feature, look for a `stop_reason` of `end_turn` first, as JSON from a response with a different stop reason can be partial or absent.